**How big is the group Anthropic partnered with for the K-12 AI Fluency course, and what is it working toward?**

Anthropic's partner on AI Fluency for K-12 Educators, a Claude Academy course, is Teach For America, which has a network of over 72,000 alumni. That figure counts Teach For America's alumni; it is not a count of people who took or tested the course. As for its aim, Teach For America works to ensure every child has the foundation to learn, lead, and thrive. It is a leadership development organization with a mission to find, develop, and support extraordinary leaders to transform education and expand opportunity for all children.